**Type checker complains about `total_cost_usd` in Python**

*Python Claude Agent SDK: my checker flags arithmetic on `message.total_cost_usd`. Is the field not always a number?*

The checker is right. On the Python `ResultMessage`, the message that ends the agent loop of a `query()` call, `total_cost_usd` is typed as optional. Confirm that it isn't `None` before using it, or fall back to zero:

```python
async for message in query(prompt="Summarize this project"):
    if isinstance(message, ResultMessage):
        print(f"Running total: ${message.total_cost_usd or 0}")
```

The expression `message.total_cost_usd or 0` substitutes zero when the value is missing. Both `query` and `ResultMessage` are imported from `claude_agent_sdk`. The number is a client-side estimate, and a call may produce more than one result, each with the running total.